`policy_attestations` is the Claude API user profile field that holds a customer's zero data retention (ZDR) eligibility mark. Update it through `POST /v1/user_profiles/{id}` with the `platform-efs-attestation-2026-11-05` beta, setting the `efs_edc_20261119` key. For a customer matched against Anthropic's eligibility list, give the ID of the version you matched against:

```json
{
  "policy_attestations": {
    "efs_edc_20261119": {
      "type": "list",
      "eligibility_list_id": "elst_011CZkZEw1jJdr7oATSiWoB2"
    }
  }
}
```

For a customer who meets criteria that Anthropic approved in writing, the value is `{"type": "policy"}`. Other keys in `policy_attestations` are left unchanged.